During stand-up, a teammate tells a frontend developer to "check SES-12." The developer has only that short label and assumes he must dig up some internal identifier before his AI agent can open the exploratory testing session in TestDino.

He does not need to. In TestDino's session tools, the `sessionId` parameter accepts two forms: an internal ID, or a counter-style ID such as `SES-12`. The testdino-sessions skill, part of the TestDino plugin in the anthropics/claude-plugins-community repository, states this among its important details and also in its description.

The short label from stand-up can therefore be passed directly as `sessionId`. To read the session in detail, the tool is `get_session`, with `SES-12` as the identifier. An internal ID would be accepted there as well.